**Narrow questions bring a closer look**

Compare "Describe this editor window" with "Which line number is highlighted in the left margin?" The second request points at one small element. If that element can't be read in the default-resolution screenshot, it gives a model like Claude Opus 5.5 a reason to inspect the area at full resolution. The action involved is `zoom`, part of the Claude API computer use tool. Rewording a prompt around a specific region or element is the recommended fix whenever Claude isn't zooming where you expected it to.